An engineering manager is puzzled by a statistic: programming accounted for under a tenth of sampled use of Anthropic's agent in the chat interface. He wonders whether developers are ignoring it.

Anthropic's explanation is a contrast between two products. Software development was 8.7% of its May 2026 sample of Claude Cowork sessions, a small share that the company called "perhaps unsurprising." According to Anthropic, Claude Code is most often used by software developers for the key parts of their role: building, debugging and shipping code. Developers are much more likely to write code with Claude Code than with Claude Cowork. The work they do in Cowork, Anthropic said, is the connective, communications-focused work that surrounds every role, software engineering included. On that account, developers do use Cowork, but more for the work surrounding their code than for writing it.